Twenty is the most collaborators that the Claude Compliance API returns from `GET /v1/compliance/apps/projects/{project_id}/collaborators` when a request does not specify a page size. A caller of this List project collaborators endpoint can change that cap to a number from 1 to 100, and 100 is the ceiling. The cap is set with the optional query parameter `limit`.